Programmatic Tool Calling (PTC) on the Claude API lets Claude call tools from code in the code execution environment. In the Claude Cookbook expense analysis of November 24, 2025, run with `claude-sonnet-4-6`, it saved very little time. The comparison table listed 35.38 seconds for traditional tool calling and 34.88 seconds for PTC, a 1.4% reduction, and it showed 4 API calls for each approach. The measured gain in that run was mainly in tokens, which fell by 85.6%.